# Glossary: terms around secrets and sandboxes in self-hosted Claude Managed Agents

**Environment variable credential.** A vault credential that lets an agent's commands call a service while the sandbox holds only a stand-in for the secret. A self-hosted server accepts these credentials only with the egress gateway on.

**Egress gateway (`cma-egress`).** The proxy, off by default, that sits between sandboxes and the internet and puts real secret values into outgoing requests.

**Placeholder.** The stand-in value that the sandbox holds. It begins with `cma_ph_`. In a session created with the vault of a `GITHUB_TOKEN` credential that lists `api.github.com`, the first command below prints the placeholder. The second prints the profile of the GitHub account that owns the token, which confirms that the gateway works.

```bash
printenv GITHUB_TOKEN
curl -sS -H "Authorization: Bearer $GITHUB_TOKEN" https://api.github.com/user
```

**`injection_location`.** The credential field that says where the secret goes. A self-hosted server requires it and accepts one JSON value, `{"header": true}`. The gateway writes secrets only into request headers, and never into URLs or bodies.

**`egress.swap_header_names`.** The setting that lists the headers in which the gateway may replace a placeholder. Out of the box, `Authorization` is the only such header. To serve an API that expects its secret elsewhere, list that header together with `Authorization`. The Compose stack uses `CMA_EGRESS__SWAP_HEADER_NAMES` in `.env` for the same purpose.

**Proxy variables.** `HTTPS_PROXY` and related variables, through which sandboxes locate the gateway. With the gateway on, it is the only route to the internet, so a program that ignores these variables has no access. Java tools such as Maven and Gradle don't read them and therefore reach nothing.